Session transcripts of the claude-cookbooks research agent survive a sandbox restart on Modal because the agent's `CLAUDE_CONFIG_DIR`, which defaults to `/data`, sits on mounted storage. Anthropic's cookbook relies on the same technique in its Tier 1 local Docker deployment. On Modal, the default behavior of the deploy script `modal_app.py` is to mount a `modal.Volume` at that `/data` path.